The site lists for the built-in browser in Claude Desktop on third-party (3P) restrict which sites Claude can open, and that restriction is also how an administrator limits which sites can receive file uploads from local Code sessions (version 19.39161.0 or later). They have one gap for uploads: the lists don't limit uploads to `localhost`. Limiting which files can be uploaded is a separate control, `allowedWorkspaceFolders`.